A stargazing guide app's admin keeps losing his whole workspace save because the bucket is refused for transcripts. For now, he only wants the core safety data going to the company's Amazon S3 bucket.

Enterprise Frontier Safeguards (EFS), in beta, has two storage settings on a workspace's **Data retention** page in the Claude Console: **Sealed Safety Data storage** and **Safety Case and Transcript storage**. When Anthropic refuses the bucket for Transcripts and Safety Cases, the whole save stops.

On Claude Platform, he can save only **Sealed Safety Data storage**. Under **Safety Case and Transcript storage**, he selects **Not copied to your storage**, keeps his bucket under the other setting, and saves. That works only if the page offers the choice. If it doesn't, he contacts his Anthropic account team.